`group_by=["actor"]` in the Python SDK breaks results of Claude's Usage and Cost Analytics API (beta) down by who each request is attributed to. An actor is a user, a service account, a federated cloud identity, or, if none of those is behind the request, the API key. A federated cloud identity is an AWS or Google Cloud principal, for organizations reaching Claude through their cloud platform. Each row's `actor` is an object whose `type` states the kind; unattributable usage has `actor: null`.

```python
import anthropic

client = anthropic.Anthropic()

rows = client.beta.organization.analytics.usage.list(
    starting_at="2026-09-01T00:00:00Z",
    ending_at="2026-10-01T00:00:00Z",
    group_by=["actor"],
    order_by="requests",
)
```